**Running agents together and waiting for all of them**

Some steps in a Claude Code dynamic workflow should not begin until a whole group of subagents has reported back. A fact-check, for example, can run one verifier per claim at the same time and move on once every verdict is in. A point where execution holds until all concurrent work is done is called a barrier, and the workflow's JavaScript script gets both the concurrency and the barrier from `parallel([...])`.